The main Zoom MCP (Model Context Protocol) server has two endpoints, one per transport, as listed in the Zoom plugin's `zoom-mcp` skill:

| Transport | URL |
|---|---|
| Streamable HTTP (recommended) | `https://mcp-us.zoom.us/mcp/zoom/streamable` |
| SSE (fallback) | `https://mcp-us.zoom.us/mcp/zoom/sse` |

Both are hosted at `mcp-us.zoom.us`. Streamable HTTP is the transport that the skill recommends, and SSE (Server-Sent Events) serves as the fallback.